# How to restrict Claude Mobile apps for a whole organization

These steps apply to Claude Team and Enterprise plans. You need to be an Owner, a Primary Owner, or a user in a custom role with Owner access. The setting you will change, Mobile app restriction, determines which Claude Mobile apps members can use with their work account.

**Before you start.** Tell your members. Claude doesn't notify them ahead of time, so without your message the first sign may be the block itself. If you plan to select Block unmanaged apps, which blocks Claude for iOS and Claude for Android but leaves Claude for Intune working, confirm that Claude for Intune is set up. It is available for iOS on Enterprise plans, and without it that option leaves people with no mobile app.

**Steps**

1. Go to Organization settings > Capabilities > Claude mobile apps.
2. Under Mobile app restriction, select an option: No restriction, Block unmanaged apps, or Block all mobile apps.
3. Confirm the change if you are adding a restriction or making an existing one stricter.

**What happens next.** The option applies to every user in the organization, and owners are not exempt. Allow up to 15 minutes for it to take effect, and expect that some things already open on a phone can continue for longer.

A blocked member who opens the organization in a blocked app sees "Not available in this app" where the chat would be. The wording may differ in Claude Duet. The member stays signed in and can keep using a personal account or another organization.

To restrict only some people, use a custom role, which is possible on Enterprise plans only.